A developer of a chemistry tutoring site has drafted a lookup table for her Claude Sonnet 4.6 requests: small reasoning allowances would map to a light setting and large ones to a heavy setting. She plans to apply it mechanically across the codebase.

That table should be dropped. She is migrating Claude API calls from extended thinking, where `budget_tokens` fixes the depth, to adaptive thinking, where `output_config.effort` does. The old budget shouldn't be translated into an effort level. The starting point is the recommended effort level for the model in use, and the final value comes from comparing levels on her own evaluations.

For the tutoring site, that means running a set of real student questions at the recommended level and at others, then keeping the level whose results hold up. If `"high"` wins, the Python SDK request carries:

```python
thinking={"type": "adaptive"},
output_config={"effort": "high"},
```